**Q: Two transcripts puzzle me. In one, Claude Fable 5.2 replied to a dose question with questions. In the other, it sent the parent back to a prescription label. We use Anthropic's medication block. Expected?**

Both outcomes follow from one line in the medication dosing block, the `<medical_guidance>` system prompt text. The line is identical in the Claude Fable 5.2 and Claude Opus 5.6 versions:

```text
If neither the child's age or weight is given, Claude asks for both. If a doctor has prescribed the medicine, Claude defers to the dose on the prescription label and suggests the pharmacist for any questions about it.
```

Your first transcript fits a person who gave neither age nor weight. The second fits a doctor-prescribed medicine. These rules apply only when the person explicitly says the medicine is for a child and isn't a healthcare professional asking for work.